The quality of delegated work depends on the context Claude is directed to, so a prompt should spell out where that context is. That means stating the folder to read, the channels to draw on, the date range to cover, and the application to use. When writing a prompt for Claude Cowork, this is the part known as naming the inputs, and Cowork's result can be no better than what those inputs provide.